A chief operating officer at a mid-sized lender has been asked by her board how the firm would bring Claude to its staff, and she wants an order of steps before she asks for anyone's time. Anthropic's guide "Claude for the financial industry" answers this in its Claude adoption roadmap. According to Anthropic, most successful Claude rollouts follow three phases, which its recommended adoption playbook maps out.

First, the team lays the foundation for a pilot program, putting access and connectors in place and choosing the teams that will try Claude. Second, it runs the pilot, in which those teams use real workflows and measure results against criteria set upfront. Third, it scales out to the rest of the organization, rolling out what worked to more teams. Her board paper can therefore be organized under three headings: foundation, pilot and scale.